Append-only history is the session discipline for Claude API conversations: `system` and `tools` stay fixed from the first request to the last, and new content goes only at the end of `messages`. It guards the prompt cache, which depends on an unchanged prefix. On models that run the preserved-thinking check it also guards the model's earlier reasoning, because every thinking block is tied to the conversation it came from, and the edits that invalidate a block are the very edits that restart the cache.